**Q: Which message carries a tool-approval prompt to my Claude Code channel server, and what's in it?**

Claude Code sends `notifications/claude/channel/permission_request` to a channel, the MCP server that bridges outside systems to a session (research preview; Team and Enterprise organizations must enable channels). The transport is standard MCP, but the method and schema are Claude Code extensions. Its `params` object has four string fields: `request_id`, `tool_name` (for example `Bash` or `Write`), `description`, and `input_preview`. In TypeScript, a Zod schema for it looks like this:

```ts
import { z } from 'zod'

const PermissionRequestSchema = z.object({
  method: z.literal('notifications/claude/channel/permission_request'),
  params: z.object({
    request_id: z.string(),
    tool_name: z.string(),
    description: z.string(),
    input_preview: z.string(),
  }),
})
```

Your server formats these fields into the prompt it sends to the remote user.